`--redo <section>` is a form of the setup command in the employment-legal plugin from Anthropic's claude-for-legal repository. It re-interviews the user about one part of the practice profile, the configuration that records the company's jurisdictional footprint, review triggers, high-risk flags and escalation table.

```
/employment-legal:cold-start-interview --redo <section>
```

Used without a section name, `--redo` repeats the whole interview. Editing the config file directly is the alternative the plugin offers for the same kind of change.